Claude Managed Agents exposes the events of a session through three channels. Streaming uses `GET /v1/sessions/{id}/events/stream` and delivers events in real time over Server-Sent Events (SSE). Polling uses `GET /v1/sessions/{id}/events` and returns a paginated list of events. Webhooks work in the other direction: Anthropic sends POST requests about session state transitions to an HTTPS endpoint that you operate.